A workspace can exist even though the Admin API call that created it came back with an error. Sending that create again would add a duplicate, so read the message in the response and act on it. Usually it directs you to update the existing workspace, whose ID is in `error.details.workspace_id`. If your organization has Legacy Zero Data Retention (ZDR) and gets that instruction, archive the workspace and make a new one. When configuring customer-owned storage under Enterprise Frontier Safeguards (beta), the response that marks this case is `workspace_created_incomplete`.